An engineer runs a code migration agent on Claude Managed Agents (beta header `managed-agents-2026-04-01`) in a self-hosted environment. She expected the environment to confine web access, yet the agent pulls pages from all kinds of blogs.

The cause is where the tools execute. `web_search` and `web_fetch` run on Anthropic's servers, outside the sandbox, and only some environments constrain them:

- A cloud environment with `limited` networking applies its `allowed_hosts` list to both tools.
- A cloud environment with `unrestricted` networking does not limit them.
- A self-hosted environment does not limit them either.

Per-tool domain lists restrict the tools further, on top of anything the environment imposes. For her self-hosted setup, the fix is to put `allowed_domains` (the only hosts the tool can reach) or `blocked_domains` (hosts it can never reach) on the `web_search` and `web_fetch` entries in the agent toolset's `configs`.